A systems administrator named Helen blocked sandboxed commands from reading `~/.aws/credentials` across her company's laptops. A developer whose build script wanted that file mentioned he could just add a read exception to his own settings. Claude Code normally adds entries from an engineer's settings to a managed list, so Helen needs a lock on readable paths. In Claude Code managed settings, deployed through MDM or the admin console, she sets `allowManagedReadPathsOnly`:

```json
{
  "sandbox": {
    "enabled": true,
    "filesystem": { "allowManagedReadPathsOnly": true },
    "credentials": {
      "files": [ { "path": "~/.aws/credentials", "mode": "deny" } ]
    }
  }
}
```

An `allowRead` entry in an engineer's own settings can then no longer reopen the denied paths. The key concerns reads: `sandbox.filesystem.allowWrite`, which lets sandboxed commands write to more paths, has no managed-only lock.